**Following one `web_fetch` call through a Claude Managed Agents session**

Suppose an agent in Claude Managed Agents (beta header `managed-agents-2026-04-01`) asks `web_fetch` for a page on `docs.example.com`, and that page redirects to another site. The request does not leave from the session's sandbox: `web_fetch`, like `web_search`, runs on Anthropic's servers. Several conditions decide whether the agent gets content. They are listed here by owner, not by order of evaluation.

**The administrator's switch.** If web fetch is turned off on the **Capabilities** page of the Claude Console, the call yields an error result. The agent receives it and the session goes on.

**The organization's domains.** The same page can set allowed or blocked domains for web fetch. When it does, the URL has to satisfy that list and also the agent's per-tool list (`allowed_domains` or `blocked_domains` on the `web_fetch` entry). The redirect target faces the same test, so a permitted first URL cannot lead the agent to an excluded site. Exclusion by any one of the lists produces an error result for the agent.

**The environment's hosts.** A cloud environment with `limited` networking has an `allowed_hosts` list, and it applies to the web tools even though they run outside the sandbox. A fetch for a URL whose host that list does not match returns the error result `url_not_allowed`. A cloud environment with `unrestricted` networking adds no such limit, and neither does a self-hosted one. The per-tool lists restrict the tools further.

Searching behaves differently under `limited` networking. Where `web_fetch` reports `url_not_allowed`, `web_search` drops results from hosts that `allowed_hosts` does not match, so the agent sees a shorter set of results.